Reps, production staff and owners at a roofing business are each meant to see the right data when they ask Claude about records in their Trussi roofing CRM (customer relationship management system). The means is automatic scoping by the user's role and branch. That claim is made in the Claude marketplace listing for the Trussi AI plugin, which brings the CRM into Claude.